Which agent runs, in what environment, with which MCP credential, and on what code? A GitHub session in Claude Managed Agents answers those four questions when it is created. The agent is given as `agent=agent.id`, using the object that `client.beta.agents.create` returned. The environment is given as `environment_id=env_id`. The credential comes from a vault in the list `vault_ids=[vault_id]`, and the code comes from a `github_repository` entry in the `resources` list. In the Python SDK, the method that receives all four is `client.beta.sessions.create`.